# Decision guide: changing a cached Claude conversation midway

A long conversation on the Claude Messages API sometimes needs new instructions, a different effort level or another tool. With prompt caching on, the form of the change determines whether the cached prefix survives.

| What must change | Form that invalidates the cache | Form to send where supported |
| --- | --- | --- |
| Instructions | Editing the system prompt | A mid-conversation system message |
| Effort | Changing top-level `effort` | Per-message effort (beta) |
| Tools | Editing `tools` | Adding, removing or turning off tools in a message (beta) |

Model support differs for mid-conversation system messages and for per-message effort, so check each one for the model you call.

**How much the form matters.** Anthropic tried the first two changes both ways on Claude Fable 5.1, Claude Opus 5.5 and Claude Sonnet 5.5, using a cached conversation of about 100,000 tokens. A system prompt edit cost up to $1.26 USD, roughly 25 to 50 times the cost of the same text in a system message. A top-level effort change cost up to $1.02 USD, 20 to 40 times the in-message form. Either change sent in a message cost at most $0.026 USD.

**When errors are also a risk.** Some Claude models run a prefix check. On those models, a request that edits the system prompt or `tools` can return a 400 error, even at a natural break in the conversation. Put such changes in `messages` where your platform supports it.

**Other settings to watch.** Altering the thinking configuration or the `speed` setting also invalidates the cache, and so does switching the structured outputs format within a conversation.